**Onboarding memo: how our tooling sees a Claude Tag Bundle's repositories**

Welcome to the admin tooling rotation. Our scripts use the Claude Tag API, a beta for Claude Enterprise organizations only (beta header `experimental-claude-tag-2026-10-21`). Each Bundle, which can be attached to Slack channels or workspaces, has a write access list (`repositories`) and a read-only list (`read_only_repositories`). Learn these four behaviors first.

*One read returns both lists.* Get Bundle Repositories has no pagination, so there is no loop to write. Entries arrive in Unicode code point order with case ignored. They use whatever names GitHub has when the request runs, so an entry changes after a repository or GitHub organization is renamed, even though nobody edited the Bundle.

*A write entry can hide a read-only grant.* In claude.ai, a person can give one repository both kinds of access. The read shows that repository under write access only. Remove it from that list alone and it surfaces in the read-only list. To revoke both kinds, send both lists with the repository in neither.

*Updates replace.* Update Bundle Repositories accepts either list or both. A list you send overwrites the stored one, and its order, letter case, and repeats make no difference. A list you omit stays as it is. Anything absent from a sent list is removed, including entries that colleagues added in claude.ai. Our saved copy can be out of date, so read the current list and merge in what to keep before sending.

*One Bundle is not the whole session.* A session can write to a repository as soon as any one of its Bundles grants write access, whatever read-only grant another Bundle has. Count the Bundles that Claude Tag manages as well, such as a channel's own Bundle.